Devraj builds an assistant for a travel agency with Claude on Amazon Bedrock. He has three loose pieces in a text file: a label for his weather function, a paragraph explaining it, and a specification of its inputs. He does not know which keys hold them in the finished definition.

For Claude on Amazon Bedrock, a tool's final schema is a `toolSpec` that contains three things: `name`, `description` and `inputSchema`. The label goes in `name`, for example `get_weather`. The explanatory paragraph goes in `description`, and together with the name it helps Claude understand when to use the tool. The detailed argument specifications go in `inputSchema`, such as a required `location` string for the weather tool. With all three inside the `toolSpec`, Claude knows what information to provide and in what format.